**Reference: sections of the legal-clinic profile**

The legal-clinic plugin, in Anthropic's anthropics/claude-for-legal repository, stores a law school clinic's settings in a profile. When a user runs `/legal-clinic:customize`, the skill for adjusting that profile, Claude is told to present it in ten groups, each with a one-line summary of its current value.

| Section | What it holds |
|---|---|
| Clinic profile | Clinic name, host school, faculty lead, active practice areas, case type limits |
| Jurisdiction | Primary state, courts, agencies, local rules path |
| Supervision style | Informal or formal review queue; if formal, who reviews what before it goes out |
| Practice-area templates | Which templates are active (immigration, housing, small business, family, expungement, etc.) and any local overrides |
| Semester | Current semester, active students, rollover rules, handoff memo format |
| Output safeguards | Plain-language standards for client-facing outputs, deadline warning rules, privilege labeling |
| Seed documents | Clinic handbook, jurisdiction rules, template letters, sample memos, form libraries |
| Outputs | Supervisor guide format, client letter templates, memo scaffolds |
| Workflow | Case directories, deadline tracker location, review queue channel |
| Integrations | Document storage, Slack and court e-filing status, with fallbacks |

Some topics are spread over more than one group. Practice areas appear in Clinic profile as a list of active areas and again in Practice-area templates as templates with overrides. Review is set under Supervision style, while the channel for the review queue sits under Workflow. Deadline warning rules belong to Output safeguards, and the location of the deadline tracker belongs to Workflow. Template letters are seed documents, whereas client letter templates are listed under Outputs.